**Turning Remote Control on, turning it off, and naming the session**

To give a Claude Code session a name, use `/rename`, because text typed after the Remote Control command goes to Claude as a message as of version 2.1.347. That one step also switches Remote Control on, and the word `off` switches it off. The command in both cases is `/remote-control`:

```
/remote-control <message>
/remote-control off
```